**Help desk checklist: supporting Claude Code Desktop WSL sessions in an organization**

Use this checklist when a Windows user reports trouble running a Claude Code Desktop session inside a WSL 2 distribution.

**1. Read the failure message.** On devices managed by an organization, WSL sessions may be unavailable. If session start fails and the message says the device is managed, the organization's administrator controls that behavior, so route the ticket there.

**2. Verify the platform.** The feature needs Windows 10 or 11 with WSL 2. A machine on WSL 1 isn't supported. There must be at least one installed distribution, Ubuntu being one example, and `git` must be installed inside the distribution.

**3. For connector complaints, ask how the user accesses Desktop and which version they run.** With a third-party provider, v7.37095.0 is the dividing line:

| Claude Desktop version | **Connectors** in the **+** menu of a WSL session |
|---|---|
| Earlier than v7.37095.0 | Grayed out |
| v7.37095.0 or later | Usable |

**4. Choose the update route for an earlier version.** The user can select **Help > Check for Updates…**. When that item doesn't appear, an administrator has to be asked to update Desktop. A copy installed from the Microsoft Store is updated in the Store. Connectors can't be turned on for a WSL session in settings.

**5. Set expectations on plugins.** A report that plugins are missing describes normal behavior, since plugins are not available in WSL sessions.